**Q: Where does a new helper that calls the API belong in Anthropic's TypeScript SDK, and is there anything to watch when it exposes read-only data?**

CLAUDE.md, the contributor guide in the anthropics/anthropic-sdk-typescript repository, covers both points in its library design rules. A helper, in the guide's terms, is hand-written public code built on the generated client, and a helper that makes requests hangs off the resource it belongs to. For read-only data, the rule is that something presented as immutable can't be changed by the caller. The SDK must not hand out a reference that would let the caller change it.